First snow brings lapsed members back to a ski-touring route app, and some of their stored Claude logins no longer renew. The developer assumes these skiers all cut ties over the summer and starts drafting a win-back survey.

That conclusion doesn't follow. In Sign in with Claude, which is in beta and can change, a refresh token that has expired is rejected with `invalid_grant`. A refresh gets the identical error when the user has unlinked the app or clicked **Log out of all devices** on claude.ai, or when the token was replaced. The error code alone doesn't say which happened.

One response covers them all: consider the skier signed out and send them to sign in again with offline access, which lets the app keep its access. Where tokens are stored per device, the skier should begin that sign-in, since it ends tokens on their other devices.